After a user signs in with Claude (beta), their browser has to land somewhere you control: a location in your product, or one on the authorization server of your connector. You enter one such address while creating the OAuth app in the Claude Console. A second, needed if product and connector don't share an address, goes on the **Settings** tab and is kept with **Save changes**. Each of these addresses is a redirect URI.